The marketing staff at a craft brewery chat with Claude on the claude.ai Team plan, while its small engineering group runs a beer-pairing feature from the company's Claude Console organization. A developer asked to automate usage reports wonders which of the two to start from.

The Claude Console organization is the one that works. Usage and cost reports from the legacy Usage and Cost API require Admin API credentials, and the Admin API isn't available to organizations on the claude.ai Team plan. A company that has a Claude Console organization can use the Admin API with that organization. Signing up alone is no shortcut, because an individual Claude Console account can't create an Admin API key. Since this integration is new, the recommended API for it is the Usage and Cost Analytics API, in beta, which takes the same Admin API credentials for Claude Console organizations.